MCP Events, a Beta extension of the Model Context Protocol, fits three kinds of use case. The first is reacting to upstream activity: new messages, repository pushes, payments, incidents or calendar changes. The second is unattended agents, which run in the background with no user present and need to be woken when something happens. The third is filtered streams, where arguments narrow a large stream to something like "P1 incidents for service X" or "email from this sender".